`credentialHelper` is the path of an executable that supplies the credential for a plugin marketplace in Claude Desktop on 3P. Claude Desktop runs it as the signed-in OS user at each fetch and at each update check of that marketplace. The helper must finish with exit code `0` within 30 seconds, and it must not prompt. A new session waits only 5 seconds for an update check, which is shorter than the helper's own limit. If a run fails, users keep the marketplace version that they already have.